**Can I count on two calls running in parallel?**

*We run Claude Managed Agents with async tools in a self-hosted sandbox. One call writes to a pipe and another reads from it, so both must be live at once.*

You can't rely on that. With async tools (beta, header `managed-agents-2026-04-01`), calls can run at the same time, but the API doesn't guarantee that any two of them overlap. The opposite assumption is unsafe too, because calls can run simultaneously even when they change the same files.

In a self-hosted sandbox, several `bash` calls can be open at the same time, and your worker determines which shell runs each one.